**Q: Handing a conversation to Claude Opus 5.6. Can the `thinking` parameter stay as it was on the old model?**

Not if it was `thinking: {"type": "enabled"}`. Models with preserved thinking, the feature that governs reuse of reasoning from earlier turns, reject that setting with a 400 error. They are Claude Fable 5.2, Mythos 5.2, Fable 5.1, Mythos 5.1, Opus 5.6, Opus 5.5, Sonnet 5.6, Sonnet 5.5, and Haiku 5.5. Send this instead:

```text
thinking: {"type": "adaptive"}
```

Omitting `thinking` also gives adaptive thinking on these models. If your requests set `"disabled"` or `"between_tools"`, confirm that the new model accepts that type before switching, because a thinking type the model doesn't accept causes a 400 error.